Taking a Claude project out of the sidebar without deleting it also stops its cloud threads (tasks run as cloud sessions), including ones watching a pull request, and keeps its scheduled tasks from running. The option that does this is **Archive**, in the project's sidebar menu. It leaves one thing active: a thread on your own computer, which you end by choosing **Disconnect** from the laptop icon in that thread's header. The Projects feature is a public beta for Pro, Max, Ultra, Team, and Enterprise.